Guests ask a restaurant's booking assistant whether a table is free on Friday, and the answer lives in the reservation system's API. As a stopgap, the developer pastes the whole week's availability into every prompt, which bloats each request and still leaves the assistant unable to make a booking.

Tool use with Claude is the feature for this. It lets a developer give Claude tools to call external services and APIs from within the Messages API. For the restaurant, that means one tool that looks up open tables and another that creates a reservation, each backed by the existing reservation API. Availability then comes from a lookup during the conversation, and the pasted schedule can be dropped.

The assistant stays on the Messages API, which gives direct model prompting access and is best for custom agent loops and fine-grained control.